**Onboarding note for a teammate who is new to Claude tool use**

Start with the Claude Platform tutorial "Build a tool-using agent". It assembles a calendar-management agent in five concentric rings, and each ring is a complete program that adds exactly one concept to the one before. The path begins with a single tool call, moves on to an agentic loop written by hand, and finishes by swapping that loop for the tool runner, an SDK abstraction. Because every ring runs standalone, you can paste any one of them into an empty file without the earlier code.

Before running the Python version, set the `ANTHROPIC_API_KEY` environment variable. The SDK client picks the key up from there, so the constructor takes no arguments:

```python
import anthropic

client = anthropic.Anthropic()
```

Pay attention to the example tool, `create_calendar_event`, because its `input_schema` (the JSON Schema for its arguments) resembles real tools more than one flat string does:

- `title`, `start` and `end` are required, and `start` and `end` use `"format": "date-time"`.
- `attendees` is an optional array of strings with `"format": "email"`.
- `recurrence` is an optional nested object. Its `frequency` is `daily`, `weekly` or `monthly`, and its `count` is an integer with `"minimum": 1`.

In the first ring, `claude-opus-5-6` is asked for a 30-minute sync with two people. The expected tool input fills the required fields and `attendees`, and has no `recurrence`:

```text
{'title': 'Sync', 'start': '2026-03-30T10:00:00', 'end': '2026-03-30T10:30:00', 'attendees': ['alice@example.com', 'bob@example.com']}
```